Ingrid manages quality checks at a furniture factory, where a script sends photos of finished chairs to Claude with the instruction "check this chair." The answers vary too much to act on, and she asks her developer what can be changed without replacing the camera.

Three prompting changes can dramatically improve Claude's accuracy on images sent through the Claude API. The first is to provide detailed guidelines and analysis steps, such as stating what counts as a scratch and the order in which to inspect. The second is to use one-shot or multi-shot examples, meaning one or several sample images with the correct answers stated in the message. The third is to break a complex task into smaller steps: find the chair, examine the legs, examine the seat, and then give a verdict. The developer puts these instructions in text blocks alongside the image blocks of the user message.